**The deploy stopped immediately: did it alter anything?**

No change is made when the CloudFormation deploy for Enterprise Frontier Safeguards (EFS, in beta) customer-owned storage halts right away because the stack's name doesn't match `RoleDigest`. Your next step depends on what you were doing. After an update to a stack with another name, leave the stack alone and reach your Anthropic account team. Otherwise, run the **Connect storage** dialog's command with no edits. You can recognize this failure by an error that mentions `Fn::Select`.